A maintainer of an open-source library on an Ultra plan pressed the fix key, then waited for an edit to her project instructions that never appeared. The `f` shortcut in Claude Code `/usage` (v2.1.305 or later) does not cover every recommendation. A row may end in something other than an `/effort` command or `run` plus a command, for example:

```text
25%  Trim ~/code/api/CLAUDE.md · 49k tokens per request
```

Only some rows of this shape become a step in the prompt that Claude receives, and the others are left untouched. The prompt asks Claude to show each change before making it, so she can tell which rows were picked up. Where Claude presents no change for a row, she carries out that recommendation herself. The recommendations appear on Pro, Max, Ultra, Team, and Enterprise plans.